**Telling an agent where tests go and how to run them**

Where should new tests be placed, and which command runs them? Daniel, a QA engineer, answers these two questions for every new hire, and he expects that a coding agent will need the same answers in writing.

An example of that wording appears in the GitHub repository anthropics/terraform-provider-anthropic. Its `coding-agent` example for Claude Managed Agents includes a sample skill named `backend-conventions`, a `SKILL.md` file of house rules for a backend monorepo. One bullet covers testing:

```markdown
- Tests live next to the code as *.test.ts and run with `pnpm test`.
```

The bullet settles location, naming and execution together. Tests sit next to the code, their file names match `*.test.ts`, and the command is `pnpm test`. These are the sample's own house rules, so Daniel can keep the form and substitute his team's pattern and command.